Mei, a data engineer at a regional retailer, is filling in a Terraform file that points Anthropic at her company's Google Cloud bucket. One field asks which Google Cloud project holds the bucket. She has two identifiers for the project written in her notes, its ID and its number, and she is unsure which one belongs there.

The field is `provider_config.gcp.project_number` on the `anthropic_beta_external_storage` resource in the Anthropic Terraform provider, and it wants the project number. The project ID is the wrong value. The project in question is the one that holds the bucket, and the attribute is a string, so the number goes in quotes:

```terraform
gcp = {
  project_number = "<project_number>"
}
```

Fixing a mistake here is not an in-place edit. Any change to `provider_config` replaces the resource, destroying it and creating it again.